**My Claude API retry after a refusal says "invalid or malformed". What did I break?**

*I'm new to the fallback credit beta. I save the token from the refusal in my database, read it back, and send it on the retry to another model. The API answers:*

```text
fallback_credit_token: invalid or malformed
```

That 400 `invalid_request_error` means the token you sent isn't the one you received: it was changed or cut off. Fallback credit lets you retry a refused request on another model without paying to cache the conversation twice, and the token that claims the credit has to arrive exactly as it was issued. Since yours goes through storage, compare the stored value with the original in the refusal. Then either send the intact token or retry with no token.